**Q: I'm new to Zoom OAuth. I assume there's a plain, non-admin scope for managing who collaborates on a whiteboard. What is it called?**

The classic OAuth scopes reference in the partner-built Zoom plugin for Claude (anthropics/knowledge-work-plugins repository) doesn't list one. Its whiteboard collaborator scopes appear only in admin form, with names ending in `:admin`, and there are two of them.

`whiteboard_collaborator:read:admin` is described as "View account's whiteboard collaborator information" and covers a single API, Get collaborators of a whiteboard.

`whiteboard_collaborator:write:admin` is described as "View and manage account's whiteboard collaborator information". It covers three APIs: Update whiteboard collaborators, Share a whiteboard to new users or team chat channels, and Remove the collaborator from a whiteboard.